After seeing a complaint about a missing plugin folder, Arjun, a mobile app developer, changed a few things and kept working in Claude Code. The complaint never came back, so he told his teammate it was solved.

Silence proves nothing in this case. The message was `Failed to run: Plugin directory does not exist`, raised by a plugin hook, a command that runs on an event. Claude Code shows that failure once per session for each hook event and command, so the hook can go quiet while it is still failing.

To know the real state, Arjun runs `/reload-plugins` at the Claude Code prompt and reads its output. `Reloaded:` with no errors line confirms that the plugin's hooks no longer point at the missing directory.